**Filtered or unfiltered: comparing two ways to read Security posture activities**

Security posture activities come from the Activity Feed of Anthropic's Compliance API, `GET /v1/compliance/activities`. Each one has the type `org_security_control_attestation_updated` and records a change to an attestation, a person's statement about a security control. An integration that sends them to a security information and event management (SIEM) system can request only that type, or it can take the whole feed.

| Question | Filtered to this type | Whole feed |
|---|---|---|
| How are the activities requested? | `activity_types[]=org_security_control_attestation_updated` | No filter that leaves the type out |
| Does a forward-only reader miss late activities? | Yes | Yes |
| Is deduplication on `id` needed for overlapping re-reads? | Yes | Yes |

The second row often surprises owners of whole-feed integrations. Taking every type does nothing about timing. A Security posture activity can become queryable after the usual 1-minute indexing lag with a `created_at` in the past, and a reader that asks only for activities newer than its last read never sees it.

For an unfiltered integration, the review has two items. One is late activities, as just described. The other is unrecognized values: the handler should pass through any `type` or field value that it does not know.

The third row can be tested in either design. Once the read loop has stored an activity from a fresh attestation, run the loop again and confirm that no second copy is stored.

Teams that work with the Open Cybersecurity Schema Framework (OCSF) can map Security posture events to it. Anthropic's "Map Security posture events to OCSF" page describes how.